# Bug hunt: four faulty lines in a Python preview handler

This fragment uses the Python SDK with Claude Managed Agents (beta). It handles event deltas: `event_start` announces an upcoming `agent.message`, `event_delta` carries a text fragment, and the buffered `agent.message` delivers the authoritative content. Each branch below has one defect.

```python
previews: dict[str, BetaManagedAgentsAgentMessageEvent] = {}

for event in stream:
    match event.type:
        case "event_start":
            snapshot = accumulate_managed_agents_event(None, event)
            if snapshot is not None:
                previews[event.id] = snapshot                       # A
        case "event_delta":
            preview = accumulate_managed_agents_event(None, event)  # B
            if preview is not None:
                previews[event.event_id] = preview
        case "agent.message":
            preview = accumulate_managed_agents_event(
                event, previews.pop(event.id, None)                 # C
            )
        case "span.model_request_end":
            pass                                                    # D
        case "session.status_idle":
            break
```

**A.** An `event_start` has no `id` of its own. The key is the ID of the announced event: `previews[event.event.id] = snapshot`. That event's type sits beside it at `event.event.type`.

**B.** `None` is the right first argument when a preview begins, but a delta has to extend the stored snapshot. The call should be `accumulate_managed_agents_event(previews.get(event.event_id), event)`. The text so far is then `"".join(block.text for block in preview.content)`.

**C.** The arguments are reversed. The helper takes the prior snapshot first and the stream event second: `accumulate_managed_agents_event(previews.pop(event.id, None), event)`. With that order, the buffered message replaces the preview and the `pop` removes its entry.

**D.** `span.model_request_end` means that no more deltas are coming. When a turn errors or is interrupted, the buffered message might never arrive, although this span event still does. The branch should close every preview left in the dictionary and call `previews.clear()`.

The dictionary declaration is correct. The helper folds events into `agent.message` snapshots, and the application stores them by event ID.